**Design note: an overnight code-fix pipeline on the Claude API**

*Context.* The pipeline takes a queue of small coding tasks, asks a Claude model for a fix, and runs the test suite on each result. Nobody needs an answer the same day, and every output has a pass or fail verdict.

*Effort in two passes.* Because tests can check each fix, the first pass runs everything at `low` effort, and only the failures run again at `high`. Anthropic's tests of this pattern reached the same pass rate as running all tasks at `high`, for about 40% less money. The pattern depends on having a check such as tests or a verifier, since that is what identifies the tasks to repeat.

*Batch processing.* Work that can tolerate a wait of up to 24 hours gets 50% off through batch processing. Output quality is unaffected, and the price of the discount is latency. Our queue can wait that long, so we submit it in batches.

*Output cap.* Early trials had attempts stopping with `stop_reason: max_tokens`, so `max_tokens` is now 64,000. Anthropic saw only 7 turns longer than that in roughly 18,000, with no rise in cost per solved task.

*Metric for model choice.* We rank candidate models by cost per completed task and do not compare them per token. When a newer version of our model ships, we run it on our own tasks before adopting it. Most upgrades lowered cost per solved task in Anthropic's coding tests, but a newer model can move that number in either direction.